**Getting full project copies for parallel Claude Code work**

Running several Claude Code instances side by side calls for several complete copies of the codebase, each in its own directory on the local machine, so that their edits stay apart. A project that is already under Git has a way to produce those copies right away. The feature is called a Git worktree, and it extends the branching that Git provides by placing a full copy of the project in a separate folder.